Private capital general partner (GP) teams that want Claude to help monitor a portfolio, look at valuations and run analytics on their own Chronograph data have a plugin aimed at that work. It appears in the Claude marketplace under the name Chronograph GP, and the listing names those three areas, portfolio monitoring, valuations and analytics, as what it covers.